**Checklist for letting a GitHub workflow exchange its token with Anthropic**

Four things must exist before a GitHub Actions job can use workload identity federation with the Claude Admin API. Each maps to a Python method under `client.beta.organization`:

1. An identity for the job: `service_accounts.create`.
2. A record of GitHub as token issuer: `federation.issuers.create`.
3. A rule tying them together, which references both IDs: `federation.rules.create`.
4. Membership of the service account in the rule's workspace: `service_accounts.workspaces.add`.

Item 4 drops out for the Default Workspace, which contains the service account from the start. API keys are rejected for these calls, so authenticate with an `org:admin` OAuth token.